**Deciding how to collaborate and what to share**

Two questions come before handing any research to an AI: how will the collaboration work, and which data are you comfortable letting the AI see? Answering them produces a collaboration plan and a personal set of sharing rules. Claude Academy's AI Fluency for Scientists (beta) recommends settling both first, and it teaches this under the heading "Lay the groundwork."